**Why does `ant models list` throw me into an interactive screen when I run it by hand?**

That screen is `explore`, the interactive TUI (terminal user interface) of the Anthropic CLI (`ant`). At a terminal, list and retrieve commands open it whenever you give no `--format` flag. Versions before `ant` 2.17.0 also open it for `stream`.

It affects more than appearance. On lists and streams, `explore` ignores `--transform` (GJSON field extraction), `-r` (unquoted string output) and `--max-items` (the cap on total results), so those flags seem to do nothing. On a list, pass `--format json` to stay out of the TUI:

```sh
ant models list --format json --max-items 3
```